A question such as "What time is it?" depends on live data, and a request to carry out a task depends on the ability to act. Developers building AI applications with the Claude API often need to provide Claude with both. The mechanism for doing so is the tool function, a Python function that Claude can call when it needs something more to help the user. For the time question, the function Claude would call is the application's date/time tool.